**Q: My agency runs Claude for Government, and a coworker told me I can export my Claude Desktop data. I found the Import and export page, but there's no Export button. Am I missing something?**

The button is absent while the administrator setting **Export and import between computers** is off, and off is the default. Once the setting is on for you, the Export button appears on the Import and export page in Claude Desktop. A tenant administrator or your organization owner controls it from the admin portal, and it can be set per tenant, organization, or directory group. Ask one of them whether it is on for you.